A graduate student adds two plugin folders to her lab's data-cleaning agent while it runs. She writes one location in full and the other as `./plugins/plots`. Neither loads, including the one she typed correctly.

The TypeScript Agent SDK's `reloadPlugins()` rejects when its `addPlugins` list contains a relative `path` or a malformed entry, with this message:

```
add_plugins must be a list of { type: "local", path } entries with absolute paths
```

One bad entry makes Claude Code refuse the entire list, while the session keeps the plugins it already had. She fixes it by resending both folders on the running query `q`, each as `{ type: "local", path }` with an absolute path:

```typescript
await q.reloadPlugins({
  addPlugins: [
    { type: "local", path: "/home/mei/lab/plugins/cleaning" },
    { type: "local", path: "/home/mei/lab/plugins/plots" }
  ]
});
```

`addPlugins` requires Agent SDK v0.3.301 or later and Claude Code v2.1.301 or later.